Work that runs outside the main turn eventually finishes, fails, or gets stopped, and a Python Agent SDK application needs a signal when that happens. This applies to a `run_in_background` Bash command, a Monitor watch, or a background subagent. For each of these outcomes the message stream delivers a `TaskNotificationMessage`, a dataclass derived from `SystemMessage`, so checking for that type is how code detects that a background task has ended.

```python
if isinstance(message, TaskNotificationMessage):
    print(message.task_id, message.status)
```